**Keeping a Claude Code conversation clean and focused**

A clean main context window and a focused conversation in Claude Code come from limiting what a side task adds to the session. If the task is done separately and only the needed information is sent back, the rest of the work stays out of the main window. Delegating the task to a subagent, an isolated assistant with its own context window, produces this result.